**Sending back Python output with encrypted stdout**

After Claude runs Python with the code execution tool, a later request to the beta Messages API can carry the run's output and exit code with the standard output encrypted. The encrypted text uses the field `encrypted_stdout`, which replaces the `stdout` field of a plain `code_execution_result`. The remaining fields match the plain form: `stderr`, a numeric `return_code`, and `content` listing `code_execution_output` entries by `file_id`. Inside a `code_execution_tool_result` block, this variant is typed `encrypted_code_execution_result`.